# Models and speed in Claude Code 2.1.321 and 2.1.322

Two consecutive Claude Code releases in November 2026 changed which Fable model people got by default and where fast mode could run.

**Claude Fable 5.2.** Version 2.1.321, dated November 9, 2026, added Claude Fable 5.2 under the model ID `claude-fable-5-2` and made it the default Fable model. It arrived with 1M context and a price of $8/$40 per Mtok (million tokens), with cache reads at $0.20/Mtok. That cache-read figure is the rate for Fable 5.2 and does not describe other models.

**Saved model picks.** A saved pick is a model choice that Claude Code has kept for a user. The same release moved saved picks of Fable 5.1 to `fable`, on a schedule that depended on the plan:

| Plan | When a saved Fable 5.1 pick moved to `fable` |
|---|---|
| Pro, Max | At once |
| Team, Enterprise | Once the organization allows it |

Anyone who wants the older model again can name it explicitly:

```
/model claude-fable-5-1
```

**Fast mode on Vertex.** Version 2.1.322 followed on November 10, 2026, and added fast mode on Vertex in three regions: global, us and eu. The feature came with a fallback: if Vertex refuses fast mode, Claude Code drops to standard speed. A Vertex user in one of those regions can therefore still end up at standard speed after turning fast mode on.

Because these changes landed in separate versions, the installed version matters. `claude --version` prints it: 2.1.321 introduced Fable 5.2 and the move of saved picks, and 2.1.322 introduced fast mode on Vertex.